A print-on-demand shop has two secrets for its agents. One is a throwaway key for a free font lookup service. The other lets an agent send paid jobs to the shop's printing partner. The developer plans to store them in two workspaces of the shop's only Google Cloud project, so that the experimental design agent's service stays away from the printing key.

In Claude Managed Agents (beta), credentials like these are kept in vaults. The shop runs on Claude Models on Google Cloud (Anthropic managed), where Google Cloud IAM controls access and a role applies to every workspace in the project. Splitting the vaults by workspace leaves both within the scope of the same role.

Vaults with different trust levels belong in separate Google Cloud projects on this platform. The font vault goes in the design agent's project, and the printing vault goes in another project with the order workload.